Six teams at a game studio build internal tools on the Claude API, and the engineering lead wants one place to decide whether any of them may pull in webpages, instead of auditing every repository.

The Capabilities page of the Claude Console (https://platform.claude.com/settings/capabilities) provides that control for the web fetch tool, the server tool that retrieves webpages and PDFs. An organization admin can turn web fetch off for the whole organization there. After that, any Messages API request that still lists the tool in `tools` fails with a 400 `invalid_request_error` saying that web fetch is not enabled, so teams need to remove the tool from their requests first.

If a full shutdown is too blunt, the admin can leave web fetch on and set allowed or blocked domains for it on the same Capabilities page.